# Post-incident review: advisor plans that ended mid-sentence

**Summary.** A team's refactoring agent runs on the Claude Messages API with the advisor tool (beta, header `advisor-tool-2026-03-01`). Its executor, `claude-sonnet-5`, does the work and consults the advisor, `claude-opus-4-8`, for plans. After a configuration change, some plaintext plans in the logs stopped abruptly.

**The change.** An engineer wanted fewer consultations and added the last line here:

```python
{
    "type": "advisor_20260301",
    "name": "advisor",
    "model": "claude-opus-4-8",
    "max_tokens": 1024,
}
```

**First cause: the wrong cap.** Two independent integers limit the advisor. The number of calls in a turn is governed by `max_uses`, which is unlimited when omitted and counts per request instead when a turn is resumed with a resumption token. The size of each call's output is governed by `max_tokens`, which defaults to the advisor model's output cap. The engineer had set the second one, at its minimum of 1024.

**Second cause: a misread limit.** Reviewers assumed the 1024 tokens were all available for advice. The cap covers the advisor's total output for a call, so thinking tokens and advice text share it.

**How it was confirmed.** Older log entries had no `stop_reason` on advisor results, because the field is omitted unless the tool definition sets `max_tokens`. Newer entries had it. Complete plans showed `"end_turn"`, the typical value, and cut-off plans showed `"max_tokens"`. These values describe the advisor sub-call and match those of the top-level Messages API `stop_reason`.

**Actions.** The team added `max_uses` for the original goal, raised `max_tokens`, and now logs `stop_reason` for both `advisor_result` and `advisor_redacted_result` content.